**Q: I review extensions before installing them. For Claude in Chrome, why two storage permissions, and what are declarativeNetRequestWithHostAccess, nativeMessaging, and sidePanel doing?**

The two storage permissions have separate jobs. `storage` saves your preferences so they remain after you close and reopen the browser, while `unlimitedStorage` lets Claude keep more data locally than Chrome normally allows extensions, such as complex instructions for a detailed workflow.

`declarativeNetRequestWithHostAccess` lets the extension identify itself to Anthropic's servers, which helps Anthropic understand how it is used and troubleshoot issues. `nativeMessaging` will let it integrate with other Anthropic products on your computer, like Claude Desktop or Claude Code, once Anthropic enables that capability. Finally, `sidePanel` lets Claude appear as a panel at the side of the browser so you can chat while browsing any website.